# Troubleshooting: Create Skill (`POST /v1/skills`) Returns a 400 or 503

**Symptom.** An upload to the Claude API's Create Skill endpoint, `POST /v1/skills`, comes back with an error status in place of the Skill object that a successful call returns.

**Where to look.** The HTTP status alone does not identify the cause, since five different codes share status 400. Open the response body and read `error.details.error_code`. The codes specific to this endpoint are:

| `error.details.error_code` | HTTP status |
|---|---|
| `claude_code_key_creator_not_member` | 400 |
| `cmek_key_disabled` | 400 |
| `cmek_key_network_blocked` | 400 |
| `organization_on_hold` | 400 |
| `storage_quota_exceeded` | 400 |
| `cmek_context_unavailable` | 503 |

These six are not the only possible failures. Like any method of the Claude API, Create Skill can also return the general HTTP errors.

**Case: `storage_quota_exceeded` (400).** The organization has used up its file storage quota. The quota belongs to the organization, and the remedy has two steps in a fixed order. Delete files to free up space first, and then retry the upload.

**Case: `cmek_context_unavailable` (503).** The encryption settings of the workspace could not be read, so the API refused the request. Wait a few minutes and send the request again.

**Telling the two apart.** Both cases end in a retry, but they ask for different things beforehand. A quota error calls for deleting files, and an unreadable-settings error calls for waiting. Three codes begin with `cmek_`, and only `cmek_context_unavailable` carries status 503. `cmek_key_disabled` and `cmek_key_network_blocked` are 400 errors, so match on the full code and not on the prefix.